**We only want staff to see our in-house plugins in Claude. How do I get rid of Anthropic's directory?**

Remove it as a source. Anthropic's directory and partner catalogs are catalog sources, and once you remove one from a Team or Enterprise organization, members no longer see its plugins.

1. In **Organization settings**, go to **Marketplaces**.
2. Look for the row with **Catalog** under its name. Its **Sync** column says **Managed by Anthropic**, or **Managed by** followed by the partner's name if it's a partner catalog.
3. Open the menu at the end of that row and choose **Remove from organization**.
4. In the **Remove source** dialog, confirm by selecting **Remove**.

The removal can be undone later by adding the source again through **Browse Anthropic sources**.